**Quick one: top-level keys of each item in `data` from the Claude Code Analytics API?**

There are ten. Seven are dimensions, the fields that describe who, when and where:

- `date`, an RFC 3339 UTC timestamp
- `actor`, the user or API key
- `organization_id`, a UUID
- `customer_type`
- `terminal_type`
- `subscription_type`
- `is_remote`

The remaining three group the metrics. `core_metrics` is an object with sessions, lines of code, commits and pull requests. `tool_actions` is an object with accepted and rejected counts per tool. `model_breakdown` is an array, not an object, with token counts and estimated cost for each Claude model. These records come from the Admin API endpoint `/v1/organizations/usage_report/claude_code`.